IAM roles named with the prefix `anthropic-storage-broker-` or `anthropic-review-broker-` live in Anthropic's AWS account and are its callers into your customer-owned Amazon S3 setup for Enterprise Frontier Safeguards (EFS, beta). They call `sts:AssumeRole` and `sts:SetSourceIdentity` against the setup's roles only, in the AWS account holding your bucket, and the setup files permit them nothing more. Work in Amazon S3 and AWS KMS then runs as the setup's roles, which are principals in your account.